**Claude Models on Google Cloud (Google managed): in scope for Access Transparency, yes or no?**

No. Access Transparency doesn't cover your requests to Claude Models on Google Cloud (Google managed). This gap is stated alongside the setup for Enterprise Frontier Safeguards (EFS), the beta feature on Google Cloud's Agent Platform in which Cloud Storage buckets in your project hold encrypted copies of the prompts and responses that EFS covers. Keep the two apart when planning: a request can be covered by EFS, if its endpoint and model are in the setup guide from your Anthropic account team, and still have no Access Transparency coverage.